**Swapping the model on my coordinator: must the roster ride along in the request?**

*From other APIs I'm used to a missing field meaning "delete it", so I've been pasting the whole `multiagent` block into every update.*

You can stop pasting it. In Claude Managed Agents (beta), an `agents.update()` that leaves `multiagent` out keeps all of it, so the agent's stored multiagent configuration, including the dynamic workflows setting, stays exactly as it was. An update aimed at the model, the `system` prompt or another part of the agent doesn't need to mention the block.

The rules for changing the block come into play only when you send it. The `multiagent_20261001` type sent to an agent that already has it is merged level by level, and a different type replaces the whole block.